"Draft a Prompt" is step 1 of the five-step prompt evaluation workflow for Claude. In this step, the developer writes an initial version of the prompt they want to improve, which can be as simple as asking Claude to answer the user's question. That draft becomes the baseline against which later versions are tested. Writing it does not show whether it works; its effectiveness stays unknown until the prompt has been evaluated objectively in the later steps.